Both metadata documents have to agree on the authorization server's identifier when they are edited to send Claude through a Claude Enterprise MCP tunnel (split metadata). Copy the new `issuer` character for character, keeping its path if it has one, into the MCP server's protected-resource document. For tunnel routes `docs` and `auth`, the result includes:

```json
{"resource": "https://docs.abc123.tunnel.anthropic.com/mcp", "authorization_servers": ["https://auth.abc123.tunnel.anthropic.com"]}
```

The file is `/.well-known/oauth-protected-resource`, and the field that takes the copied value is `authorization_servers`.